**Honestly, "better" for my Claude-powered writing coach is a vibe. I have old and new outputs for every test case. Grade both out of ten and take the difference?**

With criteria that fuzzy, a direct comparison tends to be more accurate than two separate scores subtracted. Model judges are better at answering "which of these two is better" than at placing a lone output on an absolute scale. Set it up as a pairwise blind comparison: the judge reads the case input and both candidate outputs without being told which system wrote which, then picks the better one. You can also hand it a short rubric to steer what it weighs, though the rubric is optional. The result is a win rate for the new version against the old.